**Code review: a diagnostics helper for self-hosted Claude Managed Agents**

This helper was submitted for the development Docker Compose stack, whose workers run each session in a sandbox container:

```bash
# List sessions; any session not printed here is broken
docker ps --filter label=cma-server.sandbox --format '{{.Label "cma-server.session"}}'

# The server log explains every failure
docker compose logs -f cma-server
```

**Comment on the first block.** The command is correct: it prints the ID of the session behind each sandbox container. The comment is wrong. A session that is waiting for a worker has no container yet, so it is absent from this output without being broken.

**Comment on the second block.** The server log is the right tool when the readiness check reports its `database` check as `failed`. It tells you whether the database rejected the server's login, as with a wrong password, or whether an open connection broke. Add a note for the case where it shows neither: check that the server can reach the database.

**Missing: the migration log.** The server log is the wrong starting point when the server never comes up. The one-time `migrate` container builds the database tables, and the server starts only after it exits with status `0`.

**Missing: the worker log.** When an agent replies but its tool call never finishes, the first explanation is that no worker is polling the environment. The workers write to a separate log.

Add both logs ahead of the server log:

```bash
docker compose logs migrate
docker compose logs sandbox
```